**We rewrite the system prompt and add tools between turns. That's harmless, right? We're coming from Opus 5.5 to Fable 5.2.**

It isn't harmless on Claude Fable 5.2. Each Messages API request to that model goes through a prefix check. The check fails when you alter `system`, `tools`, or earlier messages in the middle of a conversation and then send thinking blocks back, and a failed check means the request receives a 400 error.

To find offending requests before switching, run a session with the `thinking-binding-controls-2026-08-01` beta header and `prefix_mismatch_behavior: "drop_block"`, log `input_transformations`, and fix every `prefix_binding_mismatch` entry. The default for `prefix_mismatch_behavior` is `"error"`; `"drop_block"` can serve as a stopgap, though dropping blocks can raise output tokens.